# How to make conversations append-only before adopting Claude Sonnet 5.6

An append-only conversation grows by adding new turns and leaves what came earlier intact. Claude Sonnet 5.6 needs this because of the prefix check: when a Messages API request includes a returned thinking block, the API verifies that everything ahead of the block is unchanged. That covers the system prompt, the tools and all earlier messages. Failing requests get a "bound to a different conversation" 400 error by default.

Success on your present model proves little. Claude Sonnet 5, Sonnet 4.6, Sonnet 4.5, Sonnet 4 and Haiku 4.5 never run the check. Claude Sonnet 5.5 and Haiku 5.5 might accept a request that Sonnet 5.6 rejects.

Work through these steps before the switch:

1. **Search for edits.** Find every place where code alters earlier turns, the system prompt or the tools during a conversation. When a product such as the Claude Agent SDK manages history for you, this step may turn up nothing to change.
2. **Replace each edit you find.** Instructions and tools, for example, can be changed without an edit.
3. **Pin changing MCP tool lists.** If an MCP server's list of tools can change, pin that list.
4. **Test on `claude-sonnet-5-6`, outside a batch.** By default, a batch item that fails the check reports no error, and the API can drop its failing thinking blocks. A clean batch run can therefore conceal edits that would produce a 400 error in a regular request.